Parent organization owner and organization admin are the roles that enable the Compliance API in two particular setups. Under Centralized Management, the job falls to a parent organization owner. In a standalone Claude Console organization, which is one with no parent organization, an organization admin does it, provided that the organization is eligible.